The pair of names `mcp-tunnel` and `mcp-proxy` identifies an MCP tunnels install for Claude Enterprise that dates from the research preview. The first is the name of that preview's Helm chart, known as chart 2, and the second is the proxy image that goes with it. Commands for upgrading to a new release also use `mcp-tunnel` as the default install name, so `mcp-proxy` is the more distinctive of the two. A tunnel on chart 2 whose page shows the banner "This is a beta tunnel" can't be upgraded in place and has to be replaced.